# Profiles in the `ant` CLI

The `ant` CLI, the command-line tool for Claude Platform, stores each interactive sign-in under a profile. A profile keeps its organization and workspace for later sign-ins, and one profile at a time is the active one, used by any command that doesn't name a profile. Until you make another profile active, the active profile is `default`.

Profile state can be inspected and edited directly through the `ant profile` subcommands. Three of them cover listing, reading and writing:

```bash
ant profile list
ant profile get --profile other-ws
ant profile set workspace_id wrkspc_01... --profile other-ws
```

The first command lists profiles. The second inspects one named profile, chosen with the `--profile` flag, here a profile called `other-ws`. The third edits a setting: it takes a key, then a value, then the profile to change, following the pattern `ant profile set <key> <value> --profile <name>`.

Six keys can be written with `ant profile set`:

- `workspace_id`
- `base_url`
- `organization_id`
- `scope`
- `client_id`
- `console_url`

A profile's settings and its credentials live in different files under the CLI's configuration directory, `$ANTHROPIC_CONFIG_DIR`. Signing in with `ant auth login` writes credentials to `credentials/<profile>.json`, and the first sign-in for a profile also creates `configs/<profile>.json`. Setting `workspace_id`, as the third command above does, records the target workspace in the profile config. Credentials that were issued earlier are not rebound to the new workspace by that edit.